**Q: We're building a little tool that moves staff in and out of Zoom Phone call pickup groups when teams change. What permissions cover the people in a group, as opposed to the group?**

Membership has a separate resource, `call_pickup_group_member`. The granular OAuth scopes reference in the partner-built Zoom plugin (anthropics/knowledge-work-plugins) lists three member endpoints. Listing call pickup group members needs `phone:read:call_pickup_group_member`. Adding members to a call pickup group needs `phone:write:call_pickup_group_member`. Removing members needs `phone:delete:call_pickup_group_member`. Each of the three comes as `:admin` or `:master`, for example `phone:write:call_pickup_group_member:admin`. Listing members uses the plain resource name with no `list_` prefix, even though listing the groups themselves uses `phone:read:list_call_pickup_groups`.